# Grafana Assistant and the Expertise Barrier in Observability

Observability, in the sense Grafana Labs works with it, means processing millions of data points every day and then analyzing and understanding them. Grafana Labs, a medium-sized software company based in North America, has worked on how organizations visualize and understand data since 2014. Its stack assigns a separate tool to each job: Grafana handles visualization, Mimir handles metrics, Loki handles logs, Tempo handles traces, and Pyroscope handles continuous profiling.

Anthropic's case study on Grafana identified the obstacle that sat on top of all this data. Traditional approaches demanded deep technical expertise from anyone who wanted to write a query, create a dashboard or navigate a complex workflow. Valuable insights therefore often stayed out of reach of the teams that needed them most.

Grafana Assistant is the company's response. It is a multi-agent assistant powered by Claude through the Claude Platform, and it lets people work with observability data in natural language conversations. The intended users span all experience levels, from CTOs to junior Site Reliability Engineers (SREs). The assistant appears as a sidebar directly inside the Grafana interface, so contextual help is available wherever the user is working. It pairs Claude's capabilities with Grafana-specific best practices and an understanding of observability workflows.

Dashboard creation shows what changes in practice. Building a dashboard typically requires significant time and expertise. Grafana Assistant creates an entire dashboard with multiple panels, selects the visualizations, writes the titles and descriptions, and places the panels. According to the case study, tasks of this kind now take minutes through natural language conversation.